To invite relevant, voluntary participation on Telegram, a post can open a group discussion, put a question to the community, begin a member Q&A, or prompt a linked channel discussion. Drafting any of these openers is the task of one of the 12 Agent Skills in Telegram Posts Skills - Automations.app, a Claude marketplace plugin. That skill is named `telegram-group-discussion-prompt`.